**The `resource` field in a Claude connector's protected resource metadata**

`resource` is a field of the protected resource metadata document (RFC 9728) that Claude reads during OAuth discovery for a remote MCP server. Its value must equal the MCP server URL exactly as the user enters it in Claude, and any path component is part of the match. For a server that users add as `https://mcp.example.com/mcp`, the field reads:

```json
"resource": "https://mcp.example.com/mcp"
```

The bare origin `https://mcp.example.com` would not meet the requirement for that server, because it drops the path.